Tokenizer version determines how much text fits in a Claude context window. On the current tokenizer, which arrived with Claude Opus 4.7, 1M tokens corresponds to roughly 555k words or 2.5M Unicode characters. Models that predate Claude Opus 4.7 fit about 750k words in the same 1M tokens. A further rule of thumb puts 200k tokens at roughly 150k words. All of these figures are approximations.